**Line by line: a Python deadline for Claude bash tool commands**

An application that implements the Claude API bash tool (`bash_20250124`) runs Claude's requested commands in one persistent bash process. In the function below, `session.process` is that process, started with `start_new_session=True` so it has its own process group. `session.execute_command` reads output until a sentinel line, a unique marker echoed after each command, shows up. `session.restart()` replaces the shell.

```python
import concurrent.futures
import os
import signal


def execute_with_timeout(session, command, timeout=30):
    with concurrent.futures.ThreadPoolExecutor(max_workers=1) as pool:
        future = pool.submit(session.execute_command, command)
        try:
            return future.result(timeout=timeout)
        except concurrent.futures.TimeoutError:
            os.killpg(session.process.pid, signal.SIGKILL)
            session.restart()
            return f"Error: command did not finish within {timeout} seconds"
```

**`pool.submit(...)`** hands the blocking read to a single worker thread. The read needs supervision because a command that never completes, one waiting for input for instance, never lets the sentinel print, and the session would stay blocked forever.

**`future.result(timeout=timeout)`** waits up to 30 seconds by default and returns the output when the command finishes in time.

**`os.killpg(...)`** runs once the deadline has passed. It sends `SIGKILL` to the whole group, which means the shell and every process that the command launched.

**`session.restart()`** provides a working shell for the next command.

**The returned string** is what Claude should be told. The function only produces text, so the caller places it in the `content` of a `tool_result` block and sets `is_error` to `true`. That flag marks the tool call as failed, and the same convention applies whenever a command fails or the session breaks.